**Seeing the real reason behind a `gh pr view` or webhook failure in Claude Code**

A sign-in problem, SAML or a rate limit can make the GitHub CLI call `gh pr view` fail, and Claude Code once reported this with just a generic exit-code line. Version 2.1.273, released September 15, 2026, passed along the error from `gh` itself. It likewise replaced the generic warning about GitHub webhook delivery for a pull request with an explanation of why setup failed, a missing linked GitHub account being one example. Both improvements were made to the `/autofix-pr` command.